`disableAutoMode` sits at the top level of Claude Code managed settings, the configuration that an administrator deploys for engineers. Set to `"disable"`, it takes auto mode out of the Shift+Tab cycle. A session that would have begun in auto mode begins in Manual mode (`default`) instead, whether `--permission-mode auto`, a settings file or the built-in default selected auto mode. Plan mode is affected too: approving a plan offers auto-accept edits in place of auto mode.

```json
{
  "disableAutoMode": "disable"
}
```